`Authorization: Bearer $ANTHROPIC_AUTH_TOKEN` is the header to send when you pause an agent on a self-hosted Claude Managed Agents server with a single sign-on token. It replaces the `x-api-key` header, which holds the server API key and is the default choice since a server starts without single sign-on.

```bash
curl "$ANTHROPIC_BASE_URL/v1/agents/agent_local_011CYm1BLqPXpQRk5khsSXrs/pause" \
  -sS \
  --fail-with-body \
  -X POST \
  -H "Authorization: Bearer $ANTHROPIC_AUTH_TOKEN" \
  -H "anthropic-version: 2026-10-21" \
  -H "anthropic-beta: managed-agents-2026-04-01"
```